**Q: Can a Claude Code hook deal with the "always allow" option, or only approve and deny individual requests?**

It can handle "always allow" too. The hook in question is `PermissionRequest`, which Claude Code 2.0.45 (November 18, 2025) added to automatically approve or deny tool permission requests with custom logic.

Claude Code 2.0.54, released November 26, 2025, extended it. That version enabled `PermissionRequest` hooks to process "always allow" suggestions and to apply permission updates. If your hook needs those two abilities, 2.0.54 is the release that introduced them, and `claude --version` tells you which version you have installed.